Noor heads customer success and skims the team's weekly pipeline update on her phone between meetings. The hand-written versions vary: one week leads with renewals, the next leaves them out. She wants the same layout each time so she can compare weeks quickly.

When scheduling a weekly digest with Claude Tag in Slack, the way to get that consistency is to name the contents in the prompt:

```text
@Claude every Monday at 9am, post a pipeline digest: deals that moved stage last week, deals stalled more than two weeks, and renewals due in the next 30 days.
```

The three items cover what moved, what is stuck, and what is coming due, so the digest reads the same way every Monday. Noor posts the message once in the team channel, which must have a Go-to-market connection such as Salesforce, HubSpot or Gong.